The Claude Enterprise security center, which compares an organization's Claude settings with Anthropic's recommended configuration, sorts its security controls into four groups: Org, chats, Cowork, and Claude Code. Every group carries its own count of controls that passed. A group isn't limited to Organization settings; it also covers settings that the organization manages through device management or Claude Code managed settings.